An operations manager relies on Claude finishing long file clean-ups while she is in meetings. Her company runs Claude Desktop on third-party inference (3P) with Amazon Bedrock, and she asks IT whether those jobs will still run unattended after mid-February 2027.

Her jobs use Auto mode, in which a safety check reviews Claude's actions and blocks risky ones. Claude Code, which runs the sessions, has a built-in check that covers for a provider that doesn't review, and it ends on February 16, 2027. From then on, the outcome depends on the provider. Sessions that receive the provider's review carry on as they did before. When an action needs a review and none arrives, it either waits for a user to approve it or doesn't run. Her jobs could therefore stall on a model that the provider doesn't review.